Porting an organization housekeeping tool from Python to Rust, an engineer at a drone mapping firm writes `client.organization` out of habit. She needs to know how the Rust version spells it, and a colleague wants the same operations in a shell script.

Those operations belong to the Admin API, which manages a Claude Console or Claude Enterprise organization's members, workspaces, invites, and API keys. The Anthropic SDK groups its endpoints under `client.organization`, the form she used in Python. Several languages write it differently:

* **Java and Rust:** `client.organization()`
* **C# and Go:** `client.Organization`
* **PHP:** `$client->organization`

Her Rust port therefore calls `client.organization()`, with parentheses. For the shell script, the `ant` CLI offers the endpoints under `ant organization`. The SDK's default client reads an Admin API key from `ANTHROPIC_API_KEY` or an access token from `ANTHROPIC_AUTH_TOKEN`.